"Respond with ONLY a JSON object" is an instruction found in both of Anthropic's Python moderation prompts for the Claude API, the one in `moderate_message` and the one in `assess_risk_level`. Each prompt also says, "Do not include markdown formatting or code fences in your response." Once Claude replies, both functions select the first content block whose `type` is `"text"` and hand its text directly to the JSON parser:

```python
text_block = next(block for block in response.content if block.type == "text")
assessment = json.loads(text_block.text)
```